**The "Preserved thinking" guide**

"Preserved thinking" is a Claude Platform guide, found at https://platform.claude.com/docs/en/build-with-claude/preserved-thinking. It covers one specific failure: a 400 error that can come back when a request includes thinking blocks (the model's reasoning content from previous responses) and the earlier turns of the conversation have been edited. The guide is relevant to anyone building on Claude Opus 5.6, a model whose adaptive thinking is always on, and it gives the reason this combination can fail.